A quality assurance tester has joined her team's run of the Research Desk workshop and is curious about how the agents' work gets graded. She knows that each filing analyst is graded by an outcome rubric, and she wants to find the finished code that starts that off.

The workshop, in Anthropic's GitHub repository anthropics/cwc-workshops, leaves the outcome kickoff as one of its numbered `TODO(workshop-N)` stubs, specifically TODO 6. The completed version is in the `research-desk/solutions` folder at `src/lib/sessions.ts`, which contains the `user.define_outcome` kickoff. The similarly named `user.message` send is elsewhere, in `src/lib/orchestrator.ts`.

Since solution files share their paths with the app, she can compare the finished `src/lib/sessions.ts` with her team's version or copy it over theirs. The server does not run the copy in the solutions folder, which is excluded from the app's build.